**Failing an MCP request until the user finishes an external step**

Some client requests cannot proceed until the user has completed something at an external URL, such as authorizing access to files in a third-party service. An MCP server in that position is permitted to answer with JSON-RPC error code `-32042`. In any situation where URL mode elicitation is not required by the user interaction, returning that code is prohibited. Model Context Protocol proposal SEP-1036, created 2025-07-22, names this error `URLElicitationRequiredError`. Changes made after the SEP was finalized are found in the current specification and its changelog.